**Q: Is there some Anthropic date class I need for `expiresAt`? I'm sorting out the import block for Managed Agents vault code in Java and can't tell what lives where.**

The timestamp uses the standard `java.time.OffsetDateTime`. The SDK classes for vaults, the beta Claude Managed Agents store for MCP server credentials, are spread over two packages. `VaultCreateParams` is in `com.anthropic.models.beta.vaults`. The credential params and the `BetaManagedAgentsMcpOAuth*` classes are one level down, in `com.anthropic.models.beta.vaults.credentials`.

```java
import com.anthropic.core.JsonValue;
import com.anthropic.models.beta.vaults.VaultCreateParams;
import com.anthropic.models.beta.vaults.credentials.BetaManagedAgentsMcpOAuthCreateParams;
import com.anthropic.models.beta.vaults.credentials.BetaManagedAgentsMcpOAuthRefreshParams;
import com.anthropic.models.beta.vaults.credentials.BetaManagedAgentsMcpOAuthRefreshUpdateParams;
import com.anthropic.models.beta.vaults.credentials.BetaManagedAgentsMcpOAuthUpdateParams;
import com.anthropic.models.beta.vaults.credentials.CredentialCreateParams;
import com.anthropic.models.beta.vaults.credentials.CredentialUpdateParams;
import java.time.OffsetDateTime;
```

`JsonValue` is on the list because vault metadata values are wrapped in it. That block covers creating a vault, adding an OAuth credential and rotating it.